**Indenting nested helpers in a log**

Farid teaches a course on agent design and projects a live log from a TypeScript Agent SDK demo. Helper agents launch helpers of their own, and in a flat list the students can't see the levels. He had been guessing the nesting from the order of the lines. `spawn_depth` on `SDKTaskStartedMessage`, the `task_started` system message, states it directly.

Claude Code sets the field only on `"local_agent"` tasks, meaning subagents, so Bash tasks don't have it. A subagent spawned by the main thread has depth `1`, one spawned by a depth `1` subagent has depth `2`, and the count continues from there. It requires Agent SDK v0.3.238 or later.

```typescript
if (message.type === "system" && message.subtype === "task_started"
    && message.spawn_depth !== undefined) {
  console.log("  ".repeat(message.spawn_depth) + message.description);
}
```